**Form mode flow in MCP elicitation**

The form mode flow in the Model Context Protocol (MCP), specification 2026-07-28, gathers structured user input over two requests:

1. The client sends `tools/call` with id 1.
2. The server needs more information and replies with an `InputRequiredResult` containing `elicitation/create` in form mode.
3. The client presents elicitation UI, and the user provides the requested information.
4. The client retries `tools/call` with id 2, including the user's response.
5. The server returns the result for id 2.